Async tools let other tool calls proceed while a slow one is open on the Claude Messages API. After the application answers the slow call with a `status: "running"` result, Claude may have other work and call other tools in place of `wait`. The application answers these calls as usual. Once the slow tool has finished, its result goes in the next message that the application sends.